A front-end developer named Aiko is writing her first Model Context Protocol (MCP) server in TypeScript. She wants a trace line whenever the report tool runs, and she has been warned that a local server must keep its logs off stdout, since logging there interferes with protocol operation.

`console.error(...)` writes to stderr, the standard error stream. She imports `McpServer` from `@modelcontextprotocol/server` and calls `console.error` in the tool handler before it returns:

```typescript
import { McpServer } from "@modelcontextprotocol/server";
import { z } from "zod";

const server = new McpServer({ name: "reports", version: "1.0.0" });

server.registerTool(
  "fetch_report",
  {
    description: "Fetch a report by id.",
    inputSchema: z.object({ reportId: z.string() }),
  },
  async ({ reportId }) => {
    console.error(`Fetching report ${reportId}`);
    return {
      content: [{ type: "text", text: `Report ${reportId} is ready.` }],
    };
  },
);
```

Over local stdio, the host application captures these lines automatically. Over Streamable HTTP, the client does not capture stderr.